**Once validation wraps up in the plugin-dev wizard, will Claude just roll into testing without telling me anything?**

No, it reports and then asks you. At the end of Phase 6, `/plugin-dev:create-plugin` in the plugin-dev plugin for Claude Code has Claude present a summary of validation results, any remaining issues and an overall quality assessment. It then asks: "Validation complete. Issues found: [count critical], [count warnings]. Would you like me to fix them now, or proceed to testing?" The bracketed parts stand for the number of critical issues and the number of warnings, and the choice between fixing and testing is yours.